**How to list every attachment in a project with the Claude Compliance API (curl)**

The List project attachments endpoint returns a project's files and documents in pages. These steps collect all of them.

**1. Get the project ID.** The `project_id` path parameter takes the ID as the list endpoint returns it, for example `claude_proj_abc123`. Store it in `PROJECT_ID`.

**2. Send the first request.** The endpoint takes an `anthropic-version` header, and `x-api-key` is an optional header. This call passes the key as a bearer token:

```bash
curl https://api.anthropic.com/v1/compliance/apps/projects/$PROJECT_ID/attachments \
    -H 'anthropic-version: 2026-10-21' \
    -H "Authorization: Bearer $ANTHROPIC_COMPLIANCE_API_KEY"
```

**3. Choose a page size if the default doesn't suit.** Without a `limit` query parameter, a request returns at most 20 results. Any value from 1 to 100 is allowed.

**4. Check `has_more`.** When it is true, more records exist. Copy the response's `next_page` value into the `page` query parameter of the next request:

```bash
curl -G https://api.anthropic.com/v1/compliance/apps/projects/$PROJECT_ID/attachments \
    --data-urlencode "limit=100" \
    --data-urlencode "page=$NEXT_PAGE" \
    -H 'anthropic-version: 2026-10-21' \
    -H "Authorization: Bearer $ANTHROPIC_COMPLIANCE_API_KEY"
```

**5. Repeat step 4** until `has_more` is false.

Send the token back exactly as it arrived. It is an opaque string, meaning that clients should not parse it or interpret its contents, because the format may change without notice.